Several times a week, Daniel fields one-off numbers questions from the product teams at a travel booking company. Each time he starts a task, he explains again how the team names its tables and columns and which metrics are the certified ones.

Since ad-hoc questions are a regular part of his job, he should create a Claude Cowork project from his analytics working folder. The working folder is where he keeps the files that Cowork reads the data model from: the schema export or dbt models, the metrics library and the data dictionary. With a project created from that folder, his naming conventions and his certified-metric list stay attached from one question to the next.

The project is recommended for people like Daniel who handle these requests regularly. To answer a single question, pointing Cowork at the folder is the setup step.